**Where `changes.json` sits in a five-step workflow**

`changes.json` is the plan file in an example Agent Skill that updates 50 PDF form fields from a spreadsheet. The workflow runs analyze → create plan file → validate plan → execute → verify, and `changes.json` is produced in the second step and checked in the third. Validating it before execution protects against references to non-existent fields, conflicting values, missed required fields and incorrectly applied updates.